A consultant, Amara, looks after Anthropic accounts for two clients with separate organizations. She wants to lay their API caps side by side and needs a key that means the same thing in both.

The rate-limit group's `id` serves as that key. In the Anthropic Terraform provider's `anthropic_rate_limits` data source (the provider is in public beta), each entry belongs to a group, and the group has an opaque identifier such as `rlg_01VPTCmyiu5ZLsWkcxYG2pY8`. That identifier is the same in every organization and never changes. The entry's own `id` differs per organization, so it would not line up across her clients.

```hcl
data "anthropic_rate_limits" "files" {
  group_type = "files"
}

output "group_ids" {
  value = [for item in data.anthropic_rate_limits.files.items : item.group.files.id]
}
```

Because the identifier is opaque, Amara uses it for matching and reads no meaning into its characters.